**When OneLogin troubleshooting for Claude needs escalation**

Certain problems call for help beyond the OneLogin mappings. Seats may be available under contract while logins report none left. Attributes for SCIM and SSO may look the same while access keeps failing. An admin may want to know which email Claude stored for a person at provisioning, or may need wrong-email ghost accounts and accidental free organizations cleared. In an Enterprise plan or Console organization using SCIM, the admin gathers attribute mapping screenshots, the affected person's email and the organization's domain, then contacts Anthropic Support.